"Add to your team" is the button that enables a connector for an organization on Claude's Team and Enterprise plans. An Owner or Primary Owner clicks "Browse connectors," selects the connector and clicks "Add to your team." Until then, members can't use a connector that isn't already enabled. Enabling makes the connector available but doesn't automatically grant anyone access, since each person still authenticates individually. Auto-connect is a separate option, in which a connector is authorized once for the entire organization.